**Q: I'm new to streaming tool calls. On Claude Models on Google Cloud (Anthropic managed), is the fine-grained kind still a preview, and what's this `eager_input_streaming` thing I should watch for?**

It isn't a preview. Fine-grained tool streaming is generally available on this Anthropic-operated platform. `eager_input_streaming` is the field associated with the feature, and it carries the one pitfall to know: it may trigger a 400 response here. If that happens, leave the field off and send the request without it.

A practical order of work is to try a request that includes `eager_input_streaming`, keep the field if the request succeeds, and remove it if you get the 400.